**Values like `C0456EFGH` and `T0123ABCD` in the Anthropic Terraform provider**

`C0456EFGH` and `T0123ABCD` illustrate the two identifiers, both Slack's own, that the Anthropic Terraform provider exposes for a channel under another workspace. A value beginning with `C` or `G` identifies the channel and is held in `channel_id`. One beginning with `T` identifies the workspace containing that channel and is held in `workspace_id`. Both are read-only strings. They make up the `slack_grid_channel.slack` block in the `sources` schema, which names the settings level behind each setting of `anthropic_beta_claude_tag_slack_workspace`.

```text
sources.guest_policy.slack_grid_channel.slack.channel_id
sources.guest_policy.slack_grid_channel.slack.workspace_id
```